A city-planning consultancy wants Claude to combine a dozen traffic studies into one briefing. No scripts are involved, so the developer assumes that structured procedures are only for programming jobs and plans to write a loose prompt.

The checklist pattern in Agent Skills (folders of instructions with a main `SKILL.md` file) works for any complex, multistep process, including analysis without code. The Skill supplies a list that Claude copies into its response and checks off. A research synthesis workflow uses five steps:

```
Research Progress:
- [ ] Step 1: Read all source documents
- [ ] Step 2: Identify key themes
- [ ] Step 3: Cross-reference claims
- [ ] Step 4: Create structured summary
- [ ] Step 5: Verify citations
```

Plain-language directions follow for each step. Step 4, for example, organizes findings by theme, with the main claim, supporting evidence from sources, and any conflicting viewpoints. Step 5 checks that every claim references the correct document.